A catalog manager at a shoe brand, Bettina, sells each style in many sizes and colours. She asks how the new assistant will tell "the trail runner" apart from "the trail runner in blue, size 40".

The backends in anthropics/commerce-agents model this with two kinds of record. A product or listing sold by size, color or tier is a family record carrying `options`. Each of its variants is a record of its own, with `option_values` and `variant_of`. The two ids are used in different places: the cart and price or restock writes take a variant's id, while the gates hold a family's. So the blue size 40 goes into the cart by its variant id. To translate Bettina's catalog, her developers read `docs/backends.md`, which maps common catalog models and says what to return for a figure the platform cannot supply.